Every morning the warehouse supervisors complain that their Power BI page takes too long to load. Daniel, who maintains it, cannot tell whether to blame the charts, the formulas, the data model, or the database behind them.

Separating those causes is the job of power-bi-performance-diagnostics, a skill in the Power BI Skills - Automations.app plugin listed in the Claude marketplace. The listing describes it this way: "Diagnose Power BI report slowness with Performance Analyzer and distinguish visual, DAX, model, and source bottlenecks." Performance Analyzer is the Power BI tool the skill names for the diagnosis, and DAX is Power BI's formula language. The four bottleneck types match Daniel's suspects: visual for the charts, DAX for the formulas, model for the data model, and source for the database. He can add the plugin through the "Add to Claude" link on its listing.